**Trimming an essay down to instructions**

Noor, a technical writer, drafted a Claude Code skill for her team's documentation style. A skill is a `SKILL.md` file of instructions, and hers grew to several pages because each rule came with its history and the reasoning behind it. She assumed the extra text would be read once and then cost nothing.

The body of a skill should be concise. Once a skill loads, its content stays in context across turns, so every line is a recurring token cost. The skill should state what to do rather than narrate how or why.

Noor rewrites a paragraph about the team's debate over headings as one line: "Use sentence case for headings." She applies the same conciseness test to the skill that she would apply to CLAUDE.md content, cutting the background and keeping the rules.